**Got an `rbac_group_` ID out of an invite payload. What's the quickest way to see which Claude Enterprise group it is?**

Fetch it from the Admin API with `GET /v1/organizations/rbac_groups/{rbac_group_id}`, which returns that one group. Your Enterprise Admin API key needs the `read:rbac_groups` scope; a key holding the read-only `read:org_audit` scope can make the call too. The Python SDK exposes it as `retrieve`:

```python
client = anthropic.Anthropic()

group = client.beta.organization.rbac_groups.retrieve(
    "rbac_group_01UvWxYzAbCdEfGhIjKlMn"
)
print(group.id, group.name, group.source_type)
```

The `name` field answers your question. Check `source_type` as well: `direct` marks a group your enterprise created itself, and `scim` marks one that your identity provider provisioned, which you can read but not modify.